Rotation is the only way to replace the secret material in a Claude Code agent proxy credential, and the Compliance API logs it as `ccr_agent_proxy_credential_rotated`. Renaming the credential or changing the host patterns it may be sent to is a separate operation, limited to those two settings. In the results of `GET /v1/compliance/activities`, that narrower operation has the type `ccr_agent_proxy_credential_updated`, so an event of this type does not indicate a new secret.